**Replacing vague agent instructions**

"Look for security issues" is too vague for an agent's system prompt; "Check for SQL injection by examining all database queries for parameterization" is the preferred form. Likewise, "Show where issues are" gives way to "Provide file:line references for each finding", and "Rate the severity of issues" becomes "Categorize as critical (security), major (bugs), or minor (style)". These three rewrites are how the plugin-dev plugin (anthropics/claude-plugins-official) teaches specificity in its System Prompt Design Patterns guide.